`bash_20250124` (shell commands) and `text_editor_20250728` (file viewing and editing) split the work between Claude and the developer's application. Claude's part ends when it returns a `tool_use` block describing the action. The application performs that action locally and reports back in a `tool_result` block. Because the Claude API is stateless, the shell session and the filesystem live in the application from one turn to the next. Anthropic hosts no sandbox for these client-side tools, so a container or virtual machine, if one is used, is hosted by the developer.